A document that states the brand voice outright is ranked above one that only shows it in use. At the bottom, voice inferred from conversational patterns earns 0.2, and patterns implicit in templates or examples earn 0.4. Written tone guidance such as "Emails should be..." earns 0.7, while a direct instruction such as "Our voice is..." earns the full 1.0. In the discover-brand skill of the Brand Voice plugin from Tribe AI, this scale is the explicitness factor, worth 25% of the ranking.